A procurement lead is planning her quarter and needs to see which vendor contracts must be cancelled soon, with the most pressing ones first.

Mode 2 of the renewal-tracker skill, part of the commercial-legal plugin in Anthropic's claude-for-legal repository, gives her that view. Its default window is the next 90 days. It measures days until the cancel-by date as `cancel_by_effective - today`, where `cancel_by_effective` is the last business day on which notice is effective. Each deadline then falls into one of three urgency bands:

- Red: 0–13 days, including today
- Orange: 14–44 days
- Yellow: 45–89 days

A contract whose deadline is 90 or more days away is outside the default window. Mode 2 includes it only if the user passed `--horizon` beyond 90. For the default report she runs:

```
/commercial-legal:renewal-tracker
```